**Q: I started the Agent Battle scoring clock at the wrong moment. Clicking Open window again is harmless and keeps what people already scored, right?**

Only half of that holds. In Agent Battle, the Claude Managed Agents workshop in Anthropic's `cwc-workshops` repository, scores count only while the scoring window is open, and the host controls that window from the `/admin` panel. The runbook's fix for opening it too early or too late is indeed to click **Open window** again, which restarts the clock from now. It comes with a warning, though: re-opening drops any scores posted before the new window started, so those earlier results don't carry over.